**Reporting routes for `usageAnalytics.list` and `costAnalytics.list`**

`usageAnalytics.list` authorizes two routes on Claude Models on Google Cloud (Anthropic managed), and `costAnalytics.list` authorizes one:

| Permission | Route |
| --- | --- |
| `usageAnalytics.list` | `GET /v1/organizations/usage_report/messages` |
| `usageAnalytics.list` | `GET /v1/organizations/analytics/usage` |
| `costAnalytics.list` | `GET /v1/organizations/analytics/cost` |

Both are `list` permissions, yet `roles/claude.viewer` and `roles/claude.user` exclude them. Within the predefined roles, usage and cost reports are readable only with `roles/claude.admin`.